Fatima, a receptionist at a large engineering firm, often has to find a colleague she has never messaged. The firm's developer is building her a lookup screen on top of Zoom Team Chat and asks which calls cover her own list and which cover the whole company.

The Contacts tag of the Zoom Team Chat API has three GET operations:

```
GET /chat/users/me/contacts                getUserContacts
GET /chat/users/me/contacts/{identifier}   getUserContact
GET /contacts                              searchCompanyContacts
```

The first lists the user's contacts, and the second gets the details of one contact. Both use `me` in the path. The third searches company contacts and sits directly at `/contacts`, outside the `/chat` prefix, which suits Fatima's search for strangers in the firm. All three follow `https://api.zoom.us/v2` and are inventoried in `team-chat.md` in the Zoom plugin for Claude.